A library consortium's catalog assistant has a function that checks whether a branch holds a given book. Claude also writes scripts that rank titles for reading lists, and the developer currently pastes availability results into the prompt by hand because those scripts can't reach the function.

Programmatic tool calling fits this gap. It lets code running inside the code execution container, the sandbox where Claude runs commands, call the developer's own tools. The ranking script can then call the availability check itself.

The capability comes with the code execution tool version `code_execution_20260120`, and `code_execution_20260521` builds on that version, so the request needs one of those two:

```json
{"type": "code_execution_20260120", "name": "code_execution"}
```

Claude Haiku 4.5 accepts both newer types, but programmatic tool calling isn't available on that model, where they behave like `code_execution_20250825`.